**Q: Did Anthropic invent the Bufo frog as a mascot for its claude-desktop-buddy desk pet?**

No, the frog existed before the project. According to the README in `characters/bufo` of the claude-desktop-buddy repository, Bufo started life as a custom emoji set known as the "bufo pack". That set spread through tech-company workspaces in the late 2010s and, in the README's words, "never left." The same README says Bufo has a reaction face for every situation and is, by all accounts, "just trying his best." In claude-desktop-buddy he appears as an example character pack for the ESP32 desk pet, with GIFs taken from the community emoji set.